**Timeline: Safety Reporting Deadlines in Section 8.3.6 of the FDA Protocol Template**

Section 8.3.6 of the FDA clinical protocol template in Anthropic's clinical-trial-protocol skill quotes five reporting deadlines from Title 21 of the Code of Federal Regulations. Each numbered limit is an outer bound with its own starting point, and some count calendar days while others count working days.

- **Immediately, investigator to sponsor (21 CFR 312.64(b)).** Any serious adverse event is reported, whether or not it is considered drug related, including events listed in the protocol or investigator brochure. The report must assess whether there is a reasonable possibility that the drug caused the event.
- **7 calendar days, sponsor to FDA (21 CFR 312.32(c)(2)).** An unexpected fatal or life-threatening suspected adverse reaction is reported as soon as possible. The count begins at the sponsor's initial receipt of the information.
- **10 working days, investigator to sponsor and reviewing Institutional Review Board (IRB) (21 CFR 812.150(a)(1)).** In Investigational Device Exemption (IDE) studies, any unanticipated adverse device effect occurring during the investigation is reported as soon as possible. The count begins when the investigator first learns of the effect. The template notes that such an effect could be considered a serious adverse event.
- **10 working days, sponsor to FDA, all reviewing IRBs and participating investigators (21 CFR 812.150(b)(1)).** A sponsor who evaluates the effect under 812.46(b) reports the results, counting from first notice of the effect. Afterward it submits whatever additional reports on the effect FDA requests.
- **15 calendar days, sponsor to FDA and all participating investigators (21 CFR 312.32(c)(1)).** Potential serious risks, from clinical trials or any other source, are reported as soon as possible in an Investigational New Drug (IND) safety report. The count begins when the sponsor determines that the information qualifies for reporting.